**Do I have to write API code to try out my new tunnel, or can I test it without a script?**

No script is needed. The MCP tunnels quickstart for Claude Platform (research preview) tests from the Claude Console. Open the Sessions page at `platform.claude.com/sessions` and click **Create session**. In the **Agent** dropdown, choose **Create new agent**, enter a name, and leave the prefilled model as it is. Under **MCP servers**, click **MCP server**, pick your tunnel, and enter `echo` for **Subdomain** and `mcp` for **Path**. Then select an environment. At that point you may see a warning that the environment blocks MCP servers, a case covered by the guidance on using the tunnel in an agent. Click **Create session** to start chatting.